Two colleagues disagree about whether their agent's start screen looks too much like Claude Code, which the branding guidelines for Claude Managed Agents (beta) do not allow. Neither needs to guess. Partners with a question about branding compliance are directed to a specific contact at Anthropic: the sales team. The address for getting in touch is https://www.anthropic.com/contact-sales.